Four thousand exhibit labels need audio-guide scripts, nobody needs them before next month, and each request repeats the museum's long style guide. The contractor building this on Claude Opus 5.5 knows the base rates, $4 per million input tokens and $20 per million output tokens, and wonders where cheaper rates for bulk or repeated work are listed.

They are on the Claude Platform Pricing page, https://platform.claude.com/docs/en/about-claude/pricing. Its full price list includes batch discounts and prompt caching rates.

Both matter here. Batch API requests get a 50% discount on input and output. Prompt caching has separate write and read prices: on Claude Opus 5.5, a 5-minute cache write costs $5 per million tokens, a 1-hour write $8, and a cache read $0.20. Read rates differ by model, so the contractor should look them up again before switching models.